Amazon sellers may want sessions, conversion, units, revenue, orders or sales broken down by a product identifier such as ASIN or SKU, or may want to check inventory. In the Windsor.ai for E-commerce plugin for Claude, one skill takes these questions and also updates listings on Amazon Seller Central through Windsor.ai. That skill is called `amazon-seller-central`.